For adding, changing or cancelling additional plans on Zoom accounts, the listed OAuth scopes are all master-only. Putting a subaccount on an additional plan maps to `billing:write:subscribe_additional_plans:master`; modifying an account's additional plan maps to `billing:update:additional_plans:master`; and cancelling additional plans maps to `billing:update:cancel_additional_plans:master`. The pairings are given in the Zoom Billing table of `skills/oauth/references/granular-scopes.md`, a reference file of the Zoom plugin in the anthropics/knowledge-work-plugins GitHub repository.